Integrating datasets that differ by technology or by study, and not only by sample, calls for system-level batch correction. Anthropic's bio-research plugin, a package of MCP server integrations and analysis skills for life science researchers, addresses this job with sysVI. The guidance lives in the plugin's scvi-tools skill, in a reference file named `batch_correction_sysvi.md`, published in the anthropics/knowledge-work-plugins repository on GitHub.